**Q: I'm new to this. My MCP chatbot in Python sometimes prints a blank answer with no error at all. What am I missing?**

Look at `stop_reason` on the Messages API response. That field says why Claude stopped, and a client that never checks it can make a refused or cut-off reply look like an empty answer. The Model Context Protocol (MCP) Python client tutorial gives special handling to three values: `tool_use` (Claude wants to call tools), `max_tokens` (the reply was cut off) and `refusal` (Claude declined to answer). Every other value, which is usually `end_turn`, is treated as a complete reply. After checking for `refusal` and `max_tokens`, the tutorial's loop finishes like this:

```python
if response.stop_reason != "tool_use":
    # The API rejects an empty assistant message, so an empty reply isn't kept.
    if response.content:
        self.messages.append({"role": "assistant", "content": response.content})
    break
```